A new backend developer, Tomás, has joined a team whose Claude API integration saves notes for later use. He reads a logged response and can't tell what kind of thing was saved. He wonders whether it is a database row, a binary file or a chat message.

What he is looking at is a memory from the Claude API's memory stores, a beta feature. A memory is a text document located at a path inside a memory store. The API returns it as a `BetaManagedAgentsMemory` object, and its `type` field has the value `"memory"`, which is how Tomás can recognize it in logs. An abbreviated response shows the shape:

```json
{
  "type": "memory",
  "id": "mem_...",
  "memory_store_id": "memstore_...",
  "path": "/projects/foo/notes.md",
  "content": null
}
```

The `path` says where the document sits, and `memory_store_id` says which store contains it. The `content` field is `null` here because the response used the `basic` view.